**Holding Claude Code at 2.1.323 until stable catches up**

A user running Claude Code 2.1.323 on a native installation wants to join the stable channel but keep that version until stable serves a later one. Two keys written together in `~/.claude/settings.json` achieve it: `{"autoUpdatesChannel": "stable", "minimumVersion": "2.1.323"}`. For any other installation, get the number from the start of the `claude --version` output and put it in `minimumVersion`. Change both keys in a single edit.